A community center streams its book club in a custom video page. Partway through an evening, the permission to chat changes, and the volunteer who maintains the page wants the interface to notice that change and update its message box.

The event to listen for in the Zoom Video SDK for Web is `chat-privilege-change`, which fires when the chat privilege changes. The payload has one field, `chatPrivilege`, typed as `ChatPrivilege`.

```typescript
client.on('chat-privilege-change', (payload: {
  chatPrivilege: ChatPrivilege;
}) => {
  console.log(payload.chatPrivilege);
});
```

The field name differs from the one in the screen sharing counterpart: `share-privilege-change` passes `privilege`, while the chat event passes `chatPrivilege`. The Zoom plugin, a partner-built Claude plugin in the anthropics/knowledge-work-plugins repository, lists both in its events reference.